A publishing house filters outbound web traffic, and Rafael has to submit the allowlist before editors log in to Claude Desktop for the first time. Most will use the company's single sign-on.

The house deploys Claude Desktop 3P, which sends model requests to its own inference provider, through the Enterprise Admin Console. On top of the Claude Desktop firewall rules list and `api.anthropic.com`, devices need these hosts when a user signs in:

```
claude.ai
assets-proxy.anthropic.com
captcha.claudeusercontent.com
hcaptcha.com
*.hcaptcha.com
challenges.cloudflare.com
```

Signing in with single sign-on also requires three more:

```
api.workos.com
auth.workos.com
sso.claude.com
```

Rafael submits both groups, since single sign-on users need the second in addition to the first. If an editor sees a message at sign-in that the browser couldn't be verified, the hosts to allow are `captcha.claudeusercontent.com`, `hcaptcha.com`, and `*.hcaptcha.com`.